For a test suite at a healthcare scheduling vendor, QA engineer Naledi needs a realistic fake reply for the code that looks up a bot identity in the Claude API. So far she has been guessing at the values.

The example response of the Claude API's Get Service Account endpoint, `GET /v1/organizations/service_accounts/{service_account_id}`, gives her values to copy. A service account is a named non-human identity in an organization. In the example, `type` is `"service_account"`, `organization_role` is `"admin"` and `name` is `"ci-deploy-bot"`. This excerpt shows those fields with the ID:

```json
{
  "id": "svac_01SDCCSbTxrXDpWc1phhtcfK",
  "name": "ci-deploy-bot",
  "organization_role": "admin",
  "type": "service_account"
}
```

These values come from one sample account. When Naledi tests against the live endpoint, she needs an OAuth access token with the `org:admin` scope, because Admin API keys are not accepted.